# How to turn on server-side refusal fallbacks for Claude Fable 5.2 in TypeScript

A refusal fallback lets a second model take over a Claude API request that the first model declines on policy grounds. The feature is opt-in, so a refused request that lacks it simply stops. For code that calls `claude-fable-5-2`, the recommendation is to include the server-side `fallbacks` parameter by default. When a policy decline occurs, the API then re-runs the same request on the fallback model within the same call.

**Step 1.** Call the beta namespace, `client.beta.messages.create`.

**Step 2.** Add the beta value to `betas` and name the fallback model in `fallbacks`.

```typescript
import Anthropic from "@anthropic-ai/sdk";

const client = new Anthropic();
const response = await client.beta.messages.create({
  model: "claude-fable-5-2",
  max_tokens: 16000,
  betas: ["server-side-fallback-2026-07-01"],
  fallbacks: [{ model: "claude-opus-4-8" }],
  messages: [{ role: "user", content: "Review this deployment script." }],
});
```

**Step 3.** Confirm that the beta value suits the form of the parameter. The array form shown above works with `server-side-fallback-2026-06-01` or `server-side-fallback-2026-07-01`. The scalar form, `fallbacks: "default"`, requires `server-side-fallback-2026-07-01`. The API answers any other `server-side-fallback-*` value with a 400.

**Step 4.** Account for the cost. If Claude Fable 5.2 declines mid-stream, that decline is billed at normal rates. The rescue, meaning the re-run on the fallback model, is billed at that model's own rates, which in this example are the rates of `claude-opus-4-8`. Cache repricing is applied automatically.